To see, from within your own application, every request that the Anthropic SDK sends to Claude, look at the OpenTelemetry spans that the SDK emits. The same mechanism produces a span for each tool executed by the SDK's tool runner. Claude Platform calls this application-side tracing SDK tracing.